Changing a Word file that already exists takes four stages under the instructions Claude follows for .docx work: a complete read of the roughly 600-line `ooxml.md` reference, unpacking the file, writing and running a Python script built on the Document library (a Python library for manipulating OOXML), and packing the result. This sequence comes from the docx skill, which Anthropic reproduced as a real-world example in "How to create Skills: Key steps, limitations, and examples", an article dated November 19, 2025.